# Runbook: a call on a message thread failed

This runbook covers message threads (beta) in the Anthropic Python SDK, the server-side conversations created with `client.beta.messages.thread(...)`.

## Step 1: did the thread keep the message?

Compare `thread.messages` before and after the failed `send()` or `stream()`.

- **It grew.** The message is stored. Try again with an empty `send()`, since passing the message a second time would duplicate it.
- **It did not grow.** Repeat the original call. If that call gave the thread a resumption token, include the token again.

The whole history may be resent on a retry, so inputs should be strings and lists, never open files, generators or paths that change.

## Step 2: restore per-call values

Values given to a single call must be passed again after any failure. The same holds after a stream that ended early, when passing a resumption token, and when disabling `resumption`.

## Step 3: was an automatic resume involved?

An automatic resume is a follow-up request that `BetaAutoResumeMiddleware` sends to continue a turn that stopped early. If one fails, or if you leave its stream, the next attempt starts the call over. Output is billed a second time and tools can run again.

## Step 4: check what the thread retained

In that case the thread holds on to the call's container. It also holds the call's `system` and `tools` if that call created the thread. When the call itself started the container, use `thread.update()` before retrying and set `container` to `None`. If it has skills, set `container` to just `{"skills": [...]}`.